The traffic separation requirement for Enterprise Frontier Safeguards (EFS), a Claude Platform beta, depends on the type of use. **Internal use**, where only your team uses Claude, calls for separating traffic with workspaces within 2 weeks. **Customer use**, where people outside your business use your product or service, calls for separating traffic with user profiles before you serve customers. The Verification Portal can ask you to confirm this before you accept the terms.